"Test" as a label on a data split does not make that split a holdout. In an eval-driven Claude cost search, whichever split's score picks the winner each round is a selection set, whatever it is called. Its scores helped choose the configuration, so they are not the number to headline. Pre-register confirm runs for the headline result, and expect shrinkage: scores usually drop in moving from the train data to the holdout.